Tripled spending in a single week is one possible rule for flagging a Claude Enterprise member, and the multiple is yours to choose. The rule needs two sums per person: the last 7 days and the prior 7. Get them from the Usage and Cost Analytics API cost endpoint with `time_bucket_width="1d"` and a range such as `starting_at="2026-06-09T00:00:00Z"` to `ending_at="2026-06-23T00:00:00Z"`, collecting rows under `group.actor.user_id`. Figures for the newest days may still move, and the final day might be incomplete. To exclude it, use `"2026-06-08T00:00:00Z"` and `"2026-06-22T00:00:00Z"` instead.